**Q: On a Claude Security version-restore event, I assumed `memory_version_id` is the old version we went back to. Then what is `restored_from_memory_version_id` for?**

It's the other way around. The Claude Compliance API activity `claude_security_knowledge_document_version_restored`, returned by `GET /v1/compliance/activities`, records that an earlier version of a scan project's knowledge document was written back as its newest version, so two versions are involved:

- `restored_from_memory_version_id` is the earlier version whose text was written back.
- `memory_version_id` is the new version that the restore produced, and it links the event to the document's version history.

Both IDs look like "memver_...". Only `memory_version_id` is optional: it is absent in the rare case that no version identifier is available for the change.